Asking the agent itself for the contents of its deliverables is a stopgap in Claude Managed Agents (beta), with two limits: non-text files cannot come through, and the returned content is paid for in output tokens. It suits cases where `scope_id` filtering of `files.list` cannot be used, because the SDK is too old or the endpoint returns an error. The request goes in another `user.message`, telling the agent to `read` every file in `/mnt/session/outputs/`; the bodies stream back as `agent.message` text. Normal retrieval should stay on the Files API list and download calls.